**Letting an MCP tool answer permission prompts in a non-interactive Claude Code run**

Permission prompts in a non-interactive Claude Code run can be handed to a tool on an MCP server. Load the server for the run, then pass the tool's full `mcp__<server>__<tool>` name to `--permission-prompt-tool`. Here, the server `permissions` supplies a tool called `approve`:

```bash
claude -p --mcp-config ./mcp.json --permission-prompt-tool mcp__permissions__approve "query"
```

The first turn may not start immediately. Claude Code holds it until this server has connected, for as long as the `MCP_TIMEOUT` startup timeout allows: 30 seconds unless changed.